A backend engineer has inherited a tangled payments module. He wants AI help that works inside the code repository itself, restructures the code and checks the result, and he would like to stay in his command line or editor while it happens.

Claude Code is the fit, according to the Claude product matrix in Anthropic's Claude Cowork product guide, a table comparing Chat, Claude Code and Claude Cowork. The matrix says Claude Code is best for agentic coding inside a repo: building, refactoring and testing. Its primary users are developers, and it runs in the terminal and the IDE, the two places where the engineer already works. The example task in the matrix is nearly his own request: "Refactor this module and run the tests."